agreement-workflows is the skill in the Propper plugin for Claude that supplies shared vocabulary for agreement work. Propper creates, sends and tracks agreements for e-signature. The vocabulary covers recipient roles and signing order. It also includes the confirmation wording that is required before anything that emails a signer or destroys data.